# Architecture decision record: an append-only transcript store

**Context.** Our service saves Claude Messages API conversations and resumes them later on Claude Fable 5.2 or Claude Mythos 5.2. Saved turns include `thinking` blocks, which hold the model's reasoning.

**Decision 1: stored turns are never rewritten.** Claude Fable 5.2 runs a prefix check on every request. Altering `system`, `tools` or earlier messages partway through and then returning thinking blocks fails it, and the result is a 400 error. A failed check is a 400 error on Claude Mythos 5.2 too. Appending avoids these edits and keeps the prompt cache warm.

**Decision 2: thinking blocks are saved and returned verbatim.** On Claude Mythos 5.2, each block goes back unchanged on every turn. Empty blocks aren't filtered out.

**Decision 3: each transcript records its account.** Claude Mythos 5.2 thinking blocks made by another account are dropped by the API, so a replay uses the producing account or an account linked to it.

**Decision 4: each transcript records its model.** Conversations begun on Claude Opus 5.6 that need their reasoning end on Claude Opus 5.6, because Claude Fable 5.2 can't read that model's blocks and the API removes them without raising an error. A handoff from Claude Fable 5.2 to Claude Opus 5.6 is permitted, since it retains the reasoning.

**Testing consequences.**
- Code coming from Claude Opus 5.5 is tested for prefix failures before the switch.
- Code that passes the check on Claude Opus 5.6 is exempt, as Claude Fable 5.2 looks for the same edits.
- Code that builds `messages` itself for Claude Mythos 5.2 is tested against `claude-mythos-5-2`, and every `prefix_binding_mismatch` entry gets fixed.